All five cloud options for Claude Code lack one particular CLI capability, and that includes Microsoft Foundry and Google Cloud (Anthropic managed), which Anthropic operates. Amazon Bedrock, Claude Platform on AWS, and Google Cloud (Google managed) are the other three without it. You need to authenticate through the Anthropic Console or a Claude subscription to use Channels.